**I assume nothing in the ACME Travel demo from anthropics/commerce-agents works until I've set up an Anthropic API key. Is that right?**

Only partly. Chat is the feature that requires a key: talking to the agents needs `ANTHROPIC_API_KEY`, which can go either in the `.env` file at the root of the repository or in the environment. Without a key, you can still browse the catalog of stays, flights and experiences, and you can still use the widgets in the merchant portal. So it is possible to start the ACME Travel example and look around first, then add the key when you want to send prompts.